**Our network team agreed to skip TLS inspection for the MCP tunnel client. Do I still have to rebuild anything?**

That depends on whether you use a setup token. When the tunnel client in a Claude Enterprise MCP tunnel is exempt from inspection, the forward proxy sees only the setup component's requests.

- **With a setup token:** Add the forward proxy's certificate authority (CA) to `tunnel-gateway` alone, since that image runs the setup component. Leave `tunnel-client` as published.
- **With your own certificates and no setup token:** Neither image needs the CA. Skip the image builds and go on to configuring the forward proxy.

One exception applies to running installs: if the setup component created the install's CA, follow the setup token case even after revoking that token.